**Which flag turns on batch mode for a Claude Managed Agents session?**

No such flag exists, because Claude Managed Agents has no batch mode. Sessions are stateful and interactive, and for that reason the Batch API discount, a Messages API pricing modifier, never applies to them, however patient you are about the results.

The Batch API is still a good way to reduce cost for tasks that aren't time-sensitive, but that work has to go through the Batch API and not through a session. For work that needs to stay in Managed Agents, use prompt caching, whose multipliers apply to session tokens identically, or try a lower effort level or a lower-cost model such as Claude Sonnet 5.6.